# The sandbox boundary in Claude Desktop Code sessions

Claude Desktop limits shell commands in Code sessions with two sandboxes: a network sandbox produced by `allowedEgressHosts` and a filesystem sandbox produced by `allowedWorkspaceFolders`. Several things sit outside that boundary even on a device where the sandbox is running.

**Processes that are never sandboxed.** Four kinds run outside: hooks that run a command, local (stdio) MCP servers, Claude Code mods, and other processes that Claude Code starts. Each can contact hosts missing from `allowedEgressHosts`, change files outside `allowedWorkspaceFolders`, and read files that `blockReadsOutsideWorkingDirectories` hides from shell commands.

**Commands that the user excludes.** A user's own Claude Code settings can contain `sandbox.excludedCommands`. Where the sandbox runs, a command that matches this setting goes through Claude Code's regular permission flow and then executes unsandboxed.

**Claude Code's own traffic.** Connections for inference, telemetry, and plugin updates run outside the sandbox.

**Features that an administrator enables.** With the iOS Simulator turned on, Claude's simulator tools run outside the sandbox. Claude's scripts do the same when the administrator allows Code Mode where the sandbox is required.

## Narrowing what runs outside

An administrator has three steps for limiting which hooks, local MCP servers, and mods run:

1. Turn off user hooks.
2. Stop user-installed mods from loading.
3. Set `isLocalDevMcpEnabled` to `false`.